A platform architect is sketching the pieces needed for agents to work on a streaming service without people on hand: something to organize the agents, something to connect them to release tooling, and something to control the service. Datadog covers all three with one system, Temper, its verified, policy-driven runtime for agents. Helix is Datadog's Kafka-comparable streaming service, and its "dark factory" is a process where agents keep working without humans present.

Temper plays three roles there. As the agent control plane for managed agents, it handles sessions, roles, work queues, and lifecycle. As the tool-builder layer, it lets agents bridge software development lifecycle (SDLC) tooling, meaning Git, CI, and deployment, with small Temper apps. As the Helix control API, it is the lifecycle surface around the data plane that exercises the workload. Each box in the architect's sketch matches one role.